**Q: How can I tell whether anyone has changed a shared Claude Managed Agents agent since it was first made?**

Look at `version`. In the Claude Managed Agents beta, a new agent starts at `"version": 1`, and the number goes up each time an update changes the agent, so anything above 1 means it has been modified. The create response adds this field to the configuration you sent, along with the ID, the type and timestamps. These are the added fields from an example response:

```json
{
  "id": "agent_01HqR2k7vXbZ9mNpL3wYcT8f",
  "type": "agent",
  "version": 1,
  "created_at": "2026-04-03T18:24:10.412Z",
  "updated_at": "2026-04-03T18:24:10.412Z",
  "archived_at": null
}
```